Productivity gains of 20 to 30 percent, together with large cuts in documentation time, are part of the opportunity that life sciences leaders are told to weigh when adopting AI. The same leaders also have to reckon with upfront investment, complex regulation, hurdles in integrating data, and the requirement that scientific judgment stay central to every result. This pairing of opportunity and challenge comes from Step 1, "Lay the foundation," of Anthropic's Enterprise AI Transformation Guide for Life Sciences.